A restaurant group's menu board pulls the allergen sheet that its chef maintains in a Claude project. The developer hard-coded the sheet's identifier in a config file. It worked until the chef corrected a typo, and now the fetch reports `No file is found with the provided id.`

In the Claude Compliance API, a `claude_proj_file_...` ID is not permanent. Every save gives the file a new ID, so a value stored before the last save usually returns 404 `not_found_error` even though the file is still there.

The config should hold the project ID instead. Before each fetch, the menu board lists the project's attachments and takes the file's current ID from the result:

```text
GET /v1/compliance/apps/projects/{project_id}/attachments
```

The same 404 body can also mean that the file was deleted or isn't in an organization the key can read.